**Does `CallWithBearerToken` let my API key send messages?**

I'm on Claude Platform on AWS and would rather use an API key than sign requests. I assumed this one action was all I needed.

It's only half of the grant. `CallWithBearerToken` works at the authentication layer: it permits a principal to authenticate with an API key, sent as a bearer token, instead of AWS SigV4 request signing. No API route maps to it, so it doesn't authorize any particular operation.

Pair it with the route-mapped actions the key holder should be able to perform. To call `POST /v1/messages` with an API key, for instance, grant both of these:

```text
aws-external-anthropic:CallWithBearerToken
aws-external-anthropic:CreateInference
```

Add `CountTokens` if the holder should also call `POST /v1/messages/count_tokens`.